**If I leave the `resource` off a statement in the Claude for Office add-in's `access_policies`, does it just apply to everybody, like the old flat list did?**

Yes. A statement with no `resource` applies everywhere and is exactly equivalent to `disabled_features`, the add-in's flat list of features switched off for everyone. Whatever you would have listed there can be written this way instead. This statement, for example, means that no user may author skills:

```json
{ "effect": "deny", "action": "skills.authoring" }
```

The `resource` is the optional piece that narrows a statement to particular documents, such as those carrying a given Microsoft Purview sensitivity label. Without it there is no document condition to check.